Microsoft Foundry (hosted on Anthropic) supports the same models for keep-tail compaction as Claude Models on Google Cloud (Google managed). On both, the feature is a Messages API beta that summarizes older turns and resends recent ones unchanged. The shared set covers Claude Fable 5.2, 5.1 and 5; Claude Mythos 5.2, 5.1 and 5; Claude Opus 5.6, 5.5, 5, 4.8, 4.7 and 4.6; Claude Sonnet 5.6, 5.5, 5 and 4.6; and Claude Haiku 5.5.